A weekly cost report at a patent-search startup has one column for tokens spent on compaction in its Claude Managed Agents sessions. Since mid-December the column has been empty, although the sessions are as long as ever.

The report is probably reading the wrong span. API tracing exports spans, records of individual operations, to an OpenTelemetry destination. On December 16, 2026, it began covering compactions in Managed Agents sessions, and the location of the usage data changed. From then on, a compaction's model and token usage were recorded on the spans for that compaction's model requests.

To repair the column, find every query, chart, and alert that pulls the model name or token counts from the compaction span, `anthropic.compaction`. Rewrite each one to read those values from the spans for the compaction's model requests.